**A session picked from the list won't run code in the background**

Elena, a data engineer on an older Claude Code release, picks yesterday's session from the list that `claude --resume` shows. She asks for a long pipeline test, and Claude sits waiting for its script instead of letting her continue the conversation.

This symptom has a known fix in Code Mode, the experimental feature in which Claude writes JavaScript that makes tool calls. It applies to versions before v2.1.328 when the session was picked from the `claude --resume` list. Elena exits, updates Claude Code, and runs the same `claude --resume` command with Code Mode on.

If she prefers to stay on her current version, she replaces `--resume` with `--continue` and keeps Code Mode on:

```bash
claude --continue
```

Should Claude still wait after the update, her next step is to start a new session in auto mode.